Someone chatting with Claude Sonnet 5.5 on claude.ai, or in one of the Claude apps, is talking to a model that runs with a system prompt, and that prompt is public. To see its text, open the Claude Platform release notes and look under system prompts. The address for this model version ends in its model ID: https://platform.claude.com/docs/en/release-notes/system-prompts/claude-sonnet-5-5.